The tenant handbook for a property management firm has already been split up, turned into lists of numbers and stored. Then the first question arrives as plain text: "Who fixes a leaking radiator?" Luis, the developer, is unsure how a sentence can be compared with numbers, and he considers trying a different embedding model for questions.

Retrieval-augmented generation (RAG), as Claude Academy's "Building with the Claude API" course teaches it, runs the user's query through the same embedding model that was used for the text chunks. An embedding model converts text into a list of numbers, called an embedding. The query embedding is then sent to the vector database holding the chunk embeddings, which finds the most similar ones. So Luis keeps his original model, embeds the radiator question with it, runs the search, and passes the closest chunk and the question to Claude.